**How to prepare before sending Transcripts to a bucket you already use**

This procedure is for Enterprise Frontier Safeguards (EFS, in beta) on Claude Platform, where a workspace already has a bucket under the required setting, **Sealed Safety Data storage**. That setting accepts only storage you own. The goal is to select the same bucket under the card's other setting, **Safety Case and Transcript storage**.

1. **Confirm that the bucket is eligible.** An Amazon S3 bucket must be able to receive Transcripts and Safety Cases. For Google Cloud Storage, check that the Data retention page shows the setting.
2. **Pick your moment.** The selection can be made at the first save or afterward, so it can wait until the next steps are done.
3. **Expect both data types.** The setting sends Transcripts and Safety Cases to one bucket as a pair, with no option to choose just one.
4. **List who can read the bucket.** Transcripts are prompts and responses written in a form your team can read. They might include requests that never produce a Safety Case, so decide on readers with that wider set in mind.
5. **Record what Anthropic can do there.** Anthropic can read Safety Cases and your Safety Case Responses, through the review role when the bucket is on Amazon S3. On either provider, its identities can't read your Transcripts, and they can't write or alter your Safety Case Responses.
6. **Select the bucket and save.**